Naming the beta, stating an API version and presenting a credential are each done in a header when a Google Cloud project's data controls are updated through the Claude API. An example call to the beta Update Google-Managed Project Data Controls endpoint carries these values:

```
anthropic-beta: google-managed-data-controls-2026-09-01
anthropic-version: 2026-10-21
Authorization: Bearer $ANTHROPIC_API_KEY
```

The version header, `anthropic-version`, is optional on this endpoint. Beta names are passed as an array in `anthropic-beta`.